An engineer at a game studio wrote a nightly script that exports what a support agent has remembered. After he changed an option so that the listing carried the saved text, no page held more than 20 items, and he suspected that his script was dropping data.

This is a limit of the beta memory store list operations in the Claude API on Amazon Bedrock. The `view` query parameter, of type `BetaManagedAgentsMemoryView`, controls whether each `memory` or `memory_version` in a response includes its `content`. List operations default to `basic`. When `view` is set to `full`, they return at most 20 items per page.

His script has to expect pages of 20 or fewer items under `full`. When he needs just one version, the Retrieve a Memory Version endpoint fetches it by ID and defaults to `full`.